To fetch one plugin version's zip file from the command line in a Claude Enterprise organization, set three shell variables: the Plugin's ID, the Plugin Version's ID (not `latest`), and a key with an accepted scope such as `read:plugins`. Then run:

```bash
curl https://api.anthropic.com/v1/organizations/plugins/$PLUGIN_ID/versions/$VERSION/content \
    -H 'anthropic-version: 2026-10-21' \
    -H "Authorization: Bearer $ANTHROPIC_API_KEY"
```

No beta header appears, so `anthropic-version` is required. This curl request calls the Plugins API's Download Plugin Version Archive endpoint.